**Code review: Compose service for the Claude apps gateway on Amazon Bedrock**

The change adds a Docker Compose service for the Claude apps gateway, the self-hosted service between Claude Code and a model provider, meant for production:

```yaml
gateway:
  image: registry.example.com/claude-gateway:<version>
  ports: ["8080:8080"]
  volumes: ["./gateway.yaml:/etc/claude/gateway.yaml:ro"]
  environment:
    OIDC_CLIENT_SECRET: ${OIDC_CLIENT_SECRET}
    GATEWAY_JWT_SECRET: ${GATEWAY_JWT_SECRET}
    GATEWAY_POSTGRES_URL: postgres://gw:pw@postgres/gateway
    AWS_ACCESS_KEY_ID: ${AWS_ACCESS_KEY_ID}
    AWS_SECRET_ACCESS_KEY: ${AWS_SECRET_ACCESS_KEY}
    AWS_SESSION_TOKEN: ${AWS_SESSION_TOKEN}
  depends_on:
    postgres:
      condition: service_healthy
```

**Approved.** The read-only mount, port 8080 and the wait for a healthy Postgres are right. The first three variables fill the `${ENV_VAR}` placeholders in `gateway.yaml`, which keeps that file fit for version control. Its `listen`, `oidc`, `session`, `store` and `upstreams` blocks and `auto_include_builtin_models: true` make up the minimal configuration. Generate the JWT secret with `openssl rand -base64 32`.

**Fix the image.** Substitute our registry and tag. We build this image ourselves around the `claude` binary.

**Remove the three `AWS_*` lines.** They are for local testing only, and production should use an instance role. The upstream entry needs no edit:

```yaml
upstreams:
  - provider: bedrock
    region: us-east-1
    auth: {}
```

Empty `auth` means the AWS default credential chain (IRSA, EC2/ECS task role, environment variables, `~/.aws`). Use IRSA on EKS, an ECS task role or an EC2 instance profile rather than static keys.

**Confirm before merging.** The AWS principal needs `bedrock:InvokeModel` and `bedrock:InvokeModelWithResponseStream` on the `inference-profile/us.anthropic.*` ARNs and also on the underlying `foundation-model/anthropic.*` ARNs. Someone must also have submitted Anthropic's one-time use case form for the account, from the Model catalog in the Bedrock console.